**Turning loose documents into a queryable graph**

A developer with plain prose documents who wants a graph of people, organizations and events, plus the links between them, has four tasks ahead. The entities have to be found, the relations mined, the duplicate mentions merged, and questions that cross several links answered. Anthropic published a worked walkthrough on March 23, 2026 that hands all four tasks to Claude. It lives in the Claude Cookbook under the title "Knowledge graph construction with Claude".